Claude Duet is a proactive agent for work that Anthropic offers as a standalone app. Throughout the day it checks connected tools such as email and calendar, and it picks up tasks without waiting to be asked. It might propose a time for the next client call, build a slide deck the user has been putting off, or prototype a website update from a meeting transcript. It can also tee up drafts in the apps a person uses, while that person stays in control of what gets sent.